A bus-timetable app's developer copies summary numbers out of job output by hand, hoping to compare them with the access history next year. `axt-verify`, Anthropic's open-source verifier for the Access Transparency transparency log (beta), has three flags for this. `--save FILE` writes out, verbatim, the checkpoint a run verified, meaning the log's signed commitment to its entries. `--from FILE` on a later run forces the log to prove it still extends that checkpoint.

```bash
axt-verify --org "$ORG" --state "$STATE" --save march.checkpoint run
axt-verify --org "$ORG" --state "$STATE" --from march.checkpoint run
```

If the key that signed the archived file has rotated out since then, supply the file with `--from-trusted` in place of `--from`. With either flag, a file whose origin is not the organization's own fails with exit status `1`.